When a support ticket reports a bug, the issue can be escalated to GitHub, GitLab or Shortcut. Urgent tickets can be flagged, and a digest of tickets can be sent once a day. All three actions appear in the Claude marketplace listing for one plugin that works through Zapier, named Zapier for Customer Support.